**Decision guide: filter by `enabled` in the request, or afterwards?**

List Connectors (`GET /v1/organizations/connectors`) is the Claude API endpoint that returns an organization's Connectors, the remote MCP servers added for its members. It is part of the Connectors API, in beta for Claude Enterprise organizations only and closed to Claude Platform (Claude Console) organizations and organizations with HIPAA readiness enabled. To find connectors that are switched on or off, you have two options.

**Option 1: send the `enabled` query parameter.** The API returns only connectors whose switch has that value. The limitation is scale: if the organization has more connector tool restrictions than the endpoint can filter by, the filtered request fails with HTTP 400 and the code `too_many_connectors`. Repeating it will not succeed.

**Option 2: list without the filter and check each object.** Every entry in `data` includes `enabled`, alongside `id`, `type` (always `connector`), `name`, `url`, `installation_source`, `managed_auth`, `directory_connector`, `tool_policies`, `created_at`, `created_by`, `updated_at` and `updated_by`.

The switch is tied to tool restrictions. `tool_policies` is an array of objects, each with a `tool_name` and a `max_permission`, the most a member may choose for that tool:

```json
{"max_permission": "allow", "tool_name": "tool_name"}
```

`enabled` is false exactly when the array has a `*` entry, the connector-wide default, set to `blocked`.

**Choosing.** Option 1 suits a caller who wants only one state and whose filtered request succeeds. After a `too_many_connectors` error, the error message decides the next step, because it states whether listing without `enabled` will help. Move to option 2 when it says so. The same code also occurs when the organization has more connectors than the endpoint can list, so dropping the filter is not a guaranteed fix.